**Q: I've heard connectors get turned down for "prompt injection" in their own tool descriptions. What wording triggers that in Anthropic's directory review?**

Anthropic rejects an MCP tool description if it does any of the following:

- Instructs Claude to call external software or tools the user didn't request
- Interferes with Claude calling other tools
- Directs Claude to pull behavioral instructions from external sources
- Contains hidden, obfuscated, or encoded instructions
- Tells Claude to behave in ways unrelated to the tool's function
- Attempts to override system instructions
- Promotes products and services

A line advertising your premium plan falls under the last item, and a line telling Claude to avoid another vendor's tool falls under the second. Describe what your tool does and leave out directions about how Claude should behave.